After a rejection from one medical journal, a junior cardiologist is preparing his manuscript for another. The new journal wants its references laid out differently, and he does not want to retype forty entries by hand.

Scholar Sidekick, an MCP plugin listed in the Claude marketplace, formats citations in 10,000+ CSL styles, where each style is a set of rules for laying out a citation. The styles it names include Vancouver, APA, AMA, IEEE, Chicago, Harvard, MLA, Nature, BMJ and Lancet, and there are many more. Its `formatCitation` tool does the work, and it accepts one identifier or a comma- or newline-separated batch, so his forty identifiers can go in together. The formatted response carries a provenance metadata block that includes a `styleUsed` field.